A TypeScript service for a property manager moves listing details from a website into a desktop application, and crashed runs keep leaving both sessions open. With the beta browser and computer toolsets in Anthropic's TypeScript SDK, build both instances, give them to the tool runner (the helper that runs the agentic loop), and close them in `finally`. `MyBrowser`, `MyDesktop`, `backend`, `display`, `urlPolicy` and `confirm` are your own code.

```typescript
const browser = new MyBrowser(backend, { urlPolicy });
const desktop = new MyDesktop(display, { confirm });
try {
  const runner = client.beta.messages.toolRunner({
    model: "claude-opus-5-6",
    max_tokens: 1024,
    tools: [browser, desktop],
    messages: [
      { role: "user", content: "Copy the listing title into the open form." }
    ],
    stream: true,
    runToolsEagerly: true
  });
  for await (const stream of runner) {
    console.log(await stream.finalMessage());
  }
} finally {
  await Promise.all([browser.close(), desktop.close()]);
}
```

The `finally` block runs after an error as well as after success. `runToolsEagerly: true` means a call can start before Claude's response has ended.